Right after a database-migration assistant changes from Claude Opus 5.5 to Claude Sonnet 5.6, the Claude API returns a 400 error. The on-call engineer blames the old model's reasoning still sitting in the transcript.

That suspect can be ruled out. A thinking block that the new model can't use is dropped for the request and never causes an error. Two other causes deserve a look:

- **The thinking setting.** A thinking type that the new model doesn't accept produces a 400 error.
- **Changed content.** On a model with preserved thinking, such as Claude Sonnet 5.6, thinking blocks are tied to `system`, `tools` and earlier messages. If the switch also changed any of these, the request fails the prefix check and can get a 400 error.

The engineer should compare the two requests, confirm the thinking type, and restore anything that was edited.